**`spend_limits().set` in the Anthropic Rust SDK**

`client.beta().organization().spend_limits().set(SpendLimitSetParams)` is the Anthropic Rust SDK method that writes an organization spend limit. It sends `POST /v1/organizations/spend_limits`, and awaiting it returns a `BetaSpendLimit`. The beta `spend_limits()` resource has four methods in total: `retrieve`, `list`, `delete` and `set`. Neither `create` nor `update` exists on it.

```rust
// params: SpendLimitSetParams
let limit = client
    .beta()
    .organization()
    .spend_limits()
    .set(params)
    .await; // BetaSpendLimit
```